**Q: My fresh clone of the Agent Battle workshop has no `server/` folder under `bot/`. My guess is that it only shows up once I run something. Is that correct?**

Yes. In the Agent Battle bot server from anthropics/cwc-workshops, the `server/` directory is created on first run, and it holds the Minecraft server jar, the world and `eula.txt`. The script `server.sh` downloads and launches the Minecraft server, version 1.20.4, in offline mode. Start it from the `bot` directory:

```bash
./server.sh &
```

The jar download happens on that first run and is about 50 MB. The other files in `bot/` are `bot.js`, which runs the mineflayer bot, along with `package.json` and `README.md`.